On the night shift at a food delivery company, Ingrid keeps a status board and would like a tile for an outside identity provider registered with the Claude API. She is hoping the record exposes a failure count and some timestamps she could display.

The Get Federation Issuer endpoint, `GET /v1/organizations/federation_issuers/{federation_issuer_id}`, is the place to look. It returns a federation issuer, a registered external OIDC identity provider, and its example response contains a `poll_status` object with three fields:

```json
"poll_status": {
  "consecutive_failures": 0,
  "last_fetched_at": "2019-12-27T18:11:19.117Z",
  "next_poll_at": "2019-12-27T18:11:19.117Z"
}
```

In the example, `consecutive_failures` is a number, while `last_fetched_at` and `next_poll_at` are timestamps. Ingrid maps all three onto her tile. The job that refreshes it must send an OAuth access token with the `org:admin` scope, because the endpoint does not accept Admin API keys.